A regional logistics company on a Claude Team plan has dispatchers building small plugins and skills, and the operations director, who is an Owner, wants one place to decide whether those creations can be offered to the whole staff. She assumed she would need one rule for skills and another for plugins.

A single control does both jobs. In a Claude Team or Enterprise organization, the **Publishing** setting decides two things: whether members can publish to the organization at all, and whether each request waits for a reviewer. It applies equally to skills and plugins.

She finds it under **Policy** in **Organization settings**. Depending on the layout, **Policy** is either a tab on the **Plugins & skills** page or its own page in the **Library** group. There she picks one of three values: **Requires review**, **Open**, or **Off**.